A developer at a regional utility inherited a customer assistant made of several cooperating agents. There are no tests for the system as a whole, and she assumes she must write a full test suite before she can consider simplifying it.

With the single-agent-loop skill from Anthropic's single agent loop kit, an existing eval (a scored set of test tasks) is not required. If there is none, or none that tests the whole system, the skill builds one with her in Claude Code. It asks for two things: a safe way to run the system on a test request, and some real requests. From there it drafts about ten tasks.

The tasks do not run straight away. The skill first has her correct what done means for each one, and it runs them only after that review.